On a tutoring site, a sidebar should show everything attached to a student's current study run with an agent. The PHP loop prints an identifier for each item and works until it meets one particular kind of attachment, where there is no identifier to print.

In Claude Managed Agents, the things attached to a session (a running conversation with an agent) are called resources. The Claude PHP SDK lists them with `$client->beta->sessions->resources->list($session->id)`, and the entries are in the result's `data` property. Every entry has a `type`, but entries of type `memory_store` have no `id`. The fix is to check the type and skip those entries before reading `$entry->id`:

```php
$listed = $client->beta->sessions->resources->list($session->id);
foreach ($listed->data as $entry) {
    if ($entry->type === 'memory_store') continue; // has no id
    echo "{$entry->id} {$entry->type}\n";
}
```